**Q: I work for a government contractor, not an agency. I assume Claude for Government is limited to actual government bodies?**

No, contractors can be eligible. Anthropic makes Claude for Government, its FedRAMP High authorized product, available to U.S. federal, state, and local government agencies and to qualifying public sector organizations. It also extends availability to organizations that support government work, and it names government contractors as an example of that group. So a county agency, a state department, a federal agency, and a company doing contract work for government all fall within the groups Anthropic lists. The agencies it names for this product are U.S. ones, at the federal, state, and local levels.